**Does the MCP Skills extension come with its own skill format? I assumed I'd have to rewrite my skills for it.**

No, the extension does not define a format of its own. In the Model Context Protocol (MCP) Skills extension (`io.modelcontextprotocol/skills`), a skill is a directory that contains a `SKILL.md` file plus optional supporting files, and it follows the Agent Skills specification at agentskills.io/specification. A code review skill, for example, could be a `code-review` directory holding `SKILL.md` and `references/checklist.md`.

What the extension defines is discovery and retrieval: how a client finds the skills that an MCP server offers and how it fetches them over MCP. The supporting files are optional, so a directory with only `SKILL.md` is also a skill.